The iubenda plugin for Claude, which covers cookie consent, a cookie scanner, and terms and conditions, includes two scan tools, three listing tools and one update tool among the tools shown in its Claude marketplace listing:

```
start_scan
get_scan
list_sites
list_pcp_services
list_site_pcp_services
update_cookie_solution
```

The first two are the scan tools, and the next three share the `list_` prefix. The last, `update_cookie_solution`, is the only listed tool whose name begins with `update_`.